**A new model usually means new parameters, right?**

*I've blocked out a day to rewrite how we configure reasoning and tool selection for Claude Opus 5.6. We're on Claude Opus 5.5 through a cloud provider. Where do I begin?*

That rewrite isn't needed. Claude Opus 5.6, which is built for long-running agentic coding and knowledge work, accepts the same thinking, effort, and tool choice settings as Claude Opus 5.5, so those parts of the request can stay.

On a cloud platform, the first step is checking that platform's model ID and setup for Claude Opus 5.6. Accepted settings can still behave differently: a given effort level doesn't mean the same amount of thinking on both models. The rest of the day is better spent on the breaking changes, such as schema keywords and edits to earlier turns.